Up to what date can a model's knowledge be counted on to be broad and dependable? Claude Platform answers with a value called the reliable knowledge cutoff, and lists the training data cutoff alongside it. For the verification-only model with the ID `claude-mythos-5-2`, both values are June 2026. That model is Claude Mythos 5.2, the same model as Claude Fable 5.2.